A naming script at a wedding photography marketplace builds resource names from a version and a team label, and it has just produced `WedPix.v2-`. The developer plans to give that name to Anthropic for a new Amazon S3 bucket.

It breaks three rules for `bucket_name`, the field in `provider_config` used when registering a bucket through the Admin API for Enterprise Frontier Safeguards (EFS, in beta) customer-owned storage. Uppercase letters are out, dots are out, and the last character can't be a hyphen. A valid name uses only lowercase letters, digits and hyphens, runs from 3 to 63 characters, begins and finishes with a letter or digit, and is globally unique. `wedpix-v2-claude` has the right form, provided no other bucket has it. When the setup file from the Claude Console will create the bucket, the name also can't be one the company already owns.